`review-reputation` is a skill in Anthropic's Small Business plugin whose connected path opens with any one of three categories: a CRM, a payments connector (PayPal, Square, or Stripe), or a storefront (Shopify or Square). Gmail or Microsoft 365 and Zoho Desk are optional, and the zero-connector fallback is pasted or exported reviews plus the web. `seo-ai-visibility`, in the same plugin, requires no connector at all. It is web-native and crawls any public site, with Shopify and Wix as optional connectors.